**For Amazon Bedrock's `invoke` path, where does the Claude model name go, and what has to be in the JSON?**

The model is named in the URL. In a raw cURL request to the `bedrock-runtime` endpoint, you place the inference profile ID (a prefix, a period and the base model ID) in `/model/{model-id}/invoke`. For Claude Opus 5.6 in `us-west-2`, that gives:

```text
https://bedrock-runtime.us-west-2.amazonaws.com/model/global.anthropic.claude-opus-5-6/invoke
```

The JSON body holds the version string, the token limit and the conversation:

```json
{
  "anthropic_version": "bedrock-2023-05-31",
  "max_tokens": 1024,
  "messages": [{"role": "user", "content": "Hello, world"}]
}
```

Here `anthropic_version` is a body field that you set yourself, with the value `bedrock-2023-05-31`. Send the body with `content-type: application/json`, and sign the request with your AWS credentials. Claude Opus 5.6 is a Covered Model, whose data retention requirement must be met before you call it.